An author extending Claude Code through a plugin can pick which capabilities to include, because each has an optional place at the plugin root. Event handlers go in `hooks/`, Agent Skills in `skills/`, specialized agents in `agents/` and slash commands in `commands/`. External tool configuration goes in a file instead of a directory, `.mcp.json`. These four directories and one file are the optional parts of the standard Claude Code plugin structure:

```
plugin-name/hooks/
plugin-name/skills/
plugin-name/agents/
plugin-name/commands/
plugin-name/.mcp.json
```